Does a tool hosted by another company get called under different rules than the rest of Claude's tools? On the Claude API it does not. After the connection is established, the behavior governing when Claude uses it is the behavior that applies to any other tool. This holds for tools supplied through the MCP protocol by company-deployed servers and connected with the Anthropic MCP connector API, known as remote MCP tools. Users should connect only servers they trust and should check security practices and terms beforehand.